A freelance developer is writing the TypeScript types for a wedding-planning assistant in which Claude asks another model for guidance. He copied the failure reasons from his web search handler, and now values turn up that his list does not cover.

The advisor tool in the beta Claude Messages API has its own set. When it fails, the `content` of the `advisor_tool_result` block is an `advisor_tool_result_error` object. Its `error_code` is one of seven values: `max_uses_exceeded`, `prompt_too_long`, `too_many_requests`, `overloaded`, `unavailable`, `execution_time_exceeded` or `model_not_found`. Four of them, `prompt_too_long`, `overloaded`, `execution_time_exceeded` and `model_not_found`, are not among the web search tool's error codes. His own type can list all seven:

```typescript
type AdvisorErrorCode =
  | "max_uses_exceeded"
  | "prompt_too_long"
  | "too_many_requests"
  | "overloaded"
  | "unavailable"
  | "execution_time_exceeded"
  | "model_not_found";
```